# Design note: what the sandbox covers in Claude Desktop on 3P Code sessions

Code is the Claude Code interface embedded in Claude Desktop on third-party (3P). The folder and network limits that an administrator configures are enforced on shell commands by a sandbox. A deployment plan has to account for four boundaries of that design.

**Platform.** On Windows devices, shell commands run unsandboxed, and the same is true on some other machines and configurations. Linux devices and Linux SSH hosts need preparation: check for two packages and install them.

**Kinds of code.** Hooks, local MCP servers, and mods run outside the sandbox. The control for them is to limit which ones run.

**Kinds of traffic.** `allowedEgressHosts` names the hosts that shell commands can reach. Web Fetch to a host outside the list isn't blocked by it. The spelling of the key also varies: a Claude apps gateway, and any Claude Desktop version before 19.28495.0, takes the earlier name `coworkEgressAllowedHosts`.

**Policy precedence.** The sandbox's folder and network limits belong to the keys that are "applied as managed policy". Claude Desktop supplies them as policy instead of passing them directly to the Claude Code process, so Claude Code's own managed settings, such as a `managed-settings.json` file, can replace them.

As an example, a fleet that mixes Linux and Windows devices under one host list gets different results. A prepared Linux device can enforce the list on shell commands, while a Windows device has no sandbox to enforce it. One side effect for users also belongs in the plan: the sandbox can hide saved logins.